The maintainer of a monorepo on a slow disk wants to count how many passes over the tree each refresh of Claude Code's changes pane costs. In the diff mod, the plugin that provides `/diff`, a refresh is a fetch. In a repository with commits, a fetch usually reads the whole tree twice.

The first read is one `git diff --numstat`, whose rows list the changed files and also give the totals. The second is one `git ls-files`, which finds untracked files.

The hunks, the blocks of changed lines drawn beneath the file list, usually take one more `git diff`. That command is limited to the paths of the files shown. The maintainer's usual count is therefore two whole-tree reads plus one path-limited diff.